Whether a citation accessor in the Anthropic C# SDK is spelled with `Citation` or `Citations` depends on the kind of location it picks from a `TextCitation`, the union that wraps each citation Claude returns. Character, page and content block locations take the singular, giving `TryPickCitationCharLocation`, `TryPickCitationPageLocation` and `TryPickCitationContentBlockLocation`. Search results and web search results add an `s`, so their methods are `TryPickCitationsSearchResultLocation` and `TryPickCitationsWebSearchResultLocation`.